**A bash Elicitation hook that declines URL-mode requests**

This script is a Claude Code Elicitation hook, run when an MCP server requests user input. It declines URL-mode requests and any request it can't read, and it leaves form requests to the dialog. Exit code 2 declines. A missing `mode` becomes an empty string, so that request goes to the dialog.

```bash
#!/bin/bash
MODE=$(jq -er '.mode // ""') || exit 2

if [ "$MODE" = "url" ]; then
  exit 2
fi
```

Install `jq` first. Without it, the script declines every request it receives.